Priya was made an admin of her logistics company's Claude Enterprise account last week. Her manager told her to limit which models the warehouse planners can pick, and she doesn't know which screen to open.

The place is the model settings page in Admin settings. That page is where admins on Claude Enterprise plans configure model entitlements, the controls that determine which models users have access to and which effort levels they can use. From there, Priya can apply limits to a specific role, such as the one her planners hold, or to the whole organization. The Claude changelog announced the feature on July 1, 2026, for Enterprise accounts, and model entitlements are in beta.